`client.beta.agents.create` accepts both `mcp_servers` and `tools`, which together connect an MCP server and set its permission policy in Claude Managed Agents (beta). This Python SDK call creates an agent on `claude-opus-5-6` whose GitHub MCP tools run without confirmation. Use its `always_allow` setting only for an MCP server that you trust.

```python
agent = client.beta.agents.create(
    name="Dev Assistant",
    model="claude-opus-5-6",
    mcp_servers=[
        {"type": "url", "name": "github", "url": "https://mcp.example.com/github"},
    ],
    tools=[
        {"type": "agent_toolset_20260401"},
        {
            "type": "mcp_toolset",
            "mcp_server_name": "github",
            "default_config": {
                "permission_policy": {"type": "always_allow"},
            },
        },
    ],
)
```